# Timeline: a matter from opening to archive in privacy-legal

This timeline follows an example matter with the slug `zenith-renewal` through the matter-workspace skill of the privacy-legal plugin, part of Anthropic's claude-for-legal repository. A matter is one client or engagement with its own folder, and the slug is that folder's name.

**Opening.** After intake, the skill seeds `matters/zenith-renewal/history.md` with a dated "Matter opened" entry. The entry states that intake is completed, gives the slug and the active status, and keeps any initial context worth preserving beyond matter.md. From here on the file is an append-only log, and the most recent event sits at the top.

**While the matter is open.** Running `/privacy-legal:matter-workspace list` goes through `matters/*/matter.md`, takes each status from the front-matter or first few lines, and prints a table:

| Slug | Client | Matter type | Status | Opened | Active |
|---|---|---|---|---|---|

If `zenith-renewal` is the currently active matter, it carries a `*`.

**Closing.** The user runs:

```
/privacy-legal:matter-workspace close zenith-renewal
```

The skill checks that `matters/zenith-renewal/` exists, adds a "Closed" entry bearing today's date to `history.md`, and moves the folder to `matters/_archived/zenith-renewal/`. Should the matter have been active at that moment, the `Active matter:` line in the practice-level CLAUDE.md is set to `none — practice-level context only`.

**After closing.** The matter still shows up in `list`, now under a separate "Archived" heading that covers `_archived/*`. Nothing has been deleted, because closing archives a matter. The skill does not enforce retention, and retention policy lies outside its scope.